A 300-character search string is too long for one style of tool discovery on the Claude API and short enough for the other. Written as a regular expression, it is 100 characters over the allowed 200. Written as a BM25 query, it fits, because those may run to 500 characters. Both maximums belong to the tool search tool, the server-side tool that lets Claude look up tools in a catalog and load them when needed.